The roadmap-update skill in Anthropic's product-management plugin tells Claude to always ask what changed when a roadmap is being reprioritized. Its stated reason is that "Priority shifts should be driven by new information, not whim." In the skill's workflow, possible answers include new information, a strategy shift, a resource change or customer feedback.